`duration_ms` appears on three tool spans in Claude Code's OpenTelemetry traces (beta), and it measures something different on each. On `claude_code.tool`, the span that also carries `tool_name`, it is wall-clock time covering both the permission wait and the execution. On `claude_code.tool.blocked_on_user`, it is the time spent waiting for the permission decision. On `claude_code.tool.execution`, it is the time spent running the tool body.